`apiKeyHelper`, the Claude Code setting for a command that prints the credential for an LLM gateway (your organization's proxy to the model provider), accepts a PowerShell invocation on Windows. Put it in `%USERPROFILE%\.claude\settings.json` and escape each backslash in the JSON string:

```json
{
  "apiKeyHelper": "powershell -NoProfile -File C:\\scripts\\get-gateway-key.ps1"
}
```

The script must print only the credential. One that reads from a vault could contain:

```powershell
vault kv get -field=api_key secret/llm-gateway/claude-code
```